Ingrid tracks spare parts for a bicycle manufacturer and wants every part code made of two letters followed by four digits. A simple text match feels too loose for that.

According to the SQL dialect reference in the data-context-extractor skill (data plugin, Anthropic's knowledge-work-plugins repository), BigQuery, Snowflake, PostgreSQL/Redshift, Databricks/Spark SQL and MySQL all support `LIKE` for string matching. Ingrid's precise pattern calls for a regular expression, or regex, and that syntax differs:

```sql
-- BigQuery
REGEXP_CONTAINS(col, r'pattern')
-- Snowflake
REGEXP_LIKE(col, 'pattern')
-- PostgreSQL/Redshift
col ~ 'pattern'
```

Databricks/Spark SQL uses `RLIKE` for regex, and MySQL uses `REGEXP`. The BigQuery form has an `r` before the quoted pattern, the Snowflake form doesn't, and PostgreSQL/Redshift uses the tilde operator in place of a function call.